**`forward_user_identity` in the Claude apps gateway**

`forward_user_identity` is a per-upstream setting in `gateway.yaml`, the file that configures a Claude apps gateway. It applies to a `provider: anthropic` upstream whose `base_url` has been pointed at a proxy you run instead of at the Anthropic API. When it is `true`, the gateway tells that proxy which developer sent each request, and the proxy can then attribute spend per developer. The default is `false`. The gateway must be running Claude Code v2.1.233 or later.

```yaml
forward_user_identity: true        # default false
```